The Whimsical plugin for Claude is described in its Claude marketplace listing as a way to "Turn ideas, conversations and code into visual explanations, editable diagrams and shared documents in Whimsical." That description names three kinds of input (ideas, conversations and code) and three kinds of output (visual explanations, editable diagrams and shared documents), with the output ending up in Whimsical.